A data engineer at a publishing house works on Google Cloud and signs in with `gcloud`. She needs to attach an uploaded file to an agent session and cannot tell where her project and workspace IDs belong in the request.

On Google Cloud (Anthropic managed), the Claude API's Add Session Resource call, a beta Managed Agents endpoint, takes both IDs in the URL path on `claude.googleapis.com`. The bearer token comes from `gcloud auth application-default print-access-token`:

```bash
curl https://claude.googleapis.com/v1/projects/$ANTHROPIC_GOOGLE_CLOUD_PROJECT/locations/global/workspaces/$ANTHROPIC_GOOGLE_CLOUD_WORKSPACE_ID/invoke/v1/sessions/$SESSION_ID/resources \
    -H 'Content-Type: application/json' \
    -H 'anthropic-version: 2026-10-21' \
    -H 'anthropic-beta: managed-agents-2026-04-01' \
    -H "Authorization: Bearer $(gcloud auth application-default print-access-token)" \
    -d '{
          "file_id": "file_011CNha8iCJcU1wXNR6q4V8w",
          "type": "file",
          "mount_path": "/uploads/receipt.pdf"
        }'
```

The location segment is `global`, and the session path follows `/invoke`. The version header, beta header and JSON body match those of the `api.anthropic.com` request. She replaces the sample `file_id` with the ID of her previously uploaded file.